**Decision Guide: Ruling Out Parallel and Evaluator-Optimizer Workflows**

Anthropic's guide "Building Effective AI Agents" states when two multi-agent patterns should be avoided. A parallel workflow runs several agents simultaneously and independently. An evaluator-optimizer workflow cycles between an AI system that generates content and another that evaluates it and gives feedback. A "yes" to any question below is a condition under which the guide advises against the pattern.

**Before choosing a parallel workflow**

- Do the agents need to build on each other's work, or need cumulative context in a specific sequence?
- Does the task require a specific order of operations, or deterministic results from running in a defined sequence?
- Would resource constraints such as model quotas make parallel processing inefficient?
- Are the agents unable to reliably coordinate changes to shared state or external systems while running at the same time?
- Is a clear conflict resolution strategy missing for cases where agents return contradictory results?
- Is the logic for aggregating results too complex, or does it lower the quality of the results?

**Before choosing an evaluator-optimizer workflow**

- Does first-attempt quality already meet requirements?
- Are the evaluation criteria subjective or unclear?
- Do time and cost constraints outweigh the quality improvements?
- Does a deterministic solution exist?
- Does the evaluator lack the domain expertise to give meaningful feedback?
- Does performance degradation outweigh the benefits?

For evaluator-optimizer workflows, the guide also names three settings where the pattern should not be used. These are real-time applications that require immediate responses, simple routine tasks like basic classification, and resource-constrained environments with strict token budgets.